# Pass or fail: three Java classes and the Claude SDK's schema validation

For structured outputs, the Claude Java SDK derives a JSON schema from a class and checks it locally inside `outputConfig(Class<T>)`, before any request is sent. Predict the outcome for each class, then read the verdict.

**Case 1**

```java
static class Sensor {
    private String myValue;

    public String getMyValue() { return myValue; }
}
```

This class defines a property. The field is `private`, yet the `public` getter exposes it, and the getter supplies the name `"myValue"`. If the method had a name outside the getter convention, it would need a `@JsonProperty` annotation.

**Case 2**

```java
static class Draft {
    @JsonIgnore
    public String genre;

    private String note;
}
```

A validation error results. The only `public` member is ignored and the non-`public` member has no `@JsonProperty`, so nothing remains to form a property. A class with no fields and no getter methods fails for the same reason, since each class must define at least one property.

**Case 3**

```java
static class Scoreboard {
    public Map<String, Integer> scores;
}
```

This also fails validation, even though `scores` is `public`. The `Map` type produces an empty `"properties"` field in the schema, which breaks the one-property minimum.

**What a pass means**

Clearing the local check is not a promise that the Claude API will accept the schema, because the API runs its own validation when the request arrives. For constraints, the SDK looks for unsupported keywords and does not validate their values. A field whose `"format"` value is unsupported might therefore get through locally and cause a remote error.